**Scoring an input set with positives and negatives**

Suppose a Claude-powered app decides whether a support ticket should be escalated, and its eval includes tickets that should be (positives) and tickets that should not (negatives). A single accuracy figure merges missed escalations and false alarms into one number. Whenever both kinds of case appear in the inputs, the grading plan should go beyond accuracy and propose precision, recall and specificity, known together as the confusion-matrix metrics.